**We hit the budget cap, one worker paused, and another was still producing output. Bug?**

That is expected behavior in Claude Managed Agents multiagent sessions (beta). All threads (one per running agent) share the session's budget cap, but each one pauses independently as the cap is reached, reporting `stop_reason: budget_reached`. A worker that already has a request in flight can finish that request while a sibling thread has already paused, so there is no single instant when everything halts.

One precedence rule matters when you look at the session as a whole. If some thread is waiting on `requires_action`, that state outranks the budget cap at the session level, so the session-level view alone may not tell you that other threads have paused on the budget.